A graduate student followed a guide and installed the server that lets Claude reach his database. He stopped halfway: he never set the values that the server reads from his system, and he doesn't know which options matter.

For this situation the MongoDB (Self-Managed MCP) plugin includes the `mongodb-mcp-setup` skill. It guides users through configuring key MongoDB MCP server options. Its description names his case among those it is meant for: a user who has the MongoDB MCP server installed but hasn't configured the required environment variables. The student adds the MongoDB (Self-Managed MCP) plugin from the Claude marketplace, and `mongodb-mcp-setup` is the skill intended to walk him through the configuration he skipped.